Adding up the costs of all threads in a Claude Managed Agents session does not reproduce the session's total. The total covers session running time on top of thread costs, and rounding is applied to each number separately. For cost reporting, the value to trust is the session-level one: `list_cost` as given by the `session.usage` event or by the `usage` field of the session object.